`activeShares_` is the map that the Canvas API example in the Zoom plugin's Windows Video SDK guide uses to prevent duplicate screen share subscriptions. It is keyed by share action pointer. If a share action is already present, the subscribe helper returns without doing anything, and an entry is written only once the subscription has succeeded:

```cpp
std::map<IZoomVideoSDKShareAction*, bool> activeShares_;

if (activeShares_.find(pShareAction) != activeShares_.end()) {
    return;
}
// ...
if (ret == ZoomVideoSDKErrors_Success) {
    activeShares_[pShareAction] = true;
}
```